Renée hosts a gardening podcast and types the show's name as her handle while setting up her page on Claude. Claude tells her the name isn't available.

A Claude username, the unique public @name in beta on Ultra plans, can be unavailable for several reasons: it may be in use, previously used, reserved, too similar to another username, or against Anthropic's rules. The direct fix is to choose a different one. Some usernames need a quick check so they go to the right person, and if Renée is asked to verify one, she follows the steps shown or contacts support.

Because this is her brand, she has another route. Anyone who can't get a username they think they should have, such as their own name, their brand, or a fan or parody name, can contact support. Anthropic reviews the request but can't promise any username.